Removing a workout from a watch corresponds to a tool named `delete_workout_from_watch`, and retrieving Garmin activities corresponds to `garmin_get_activities`. The same tool list holds `eight_sleep_get_sleep`, `apple_calendar_get_events`, `concept2_get_strokes`, `concept2_get_results` and `concept2_get_result`. An eighth entry, `athletedata_subscription_status`, carries the name of the plugin that offers them all: athletedata, described in the Claude marketplace as an AI fitness coach inside Claude.